Already collecting prompts and responses from Cowork or Claude Code through OpenTelemetry logging? That capability is real, since the telemetry streamed to your own collector can include them. When the goal is to retrieve what a session actually contained, however, Anthropic advises a different source: the per-session transcripts it retains for Claude Enterprise organizations and returns when asked. Those transcripts come from the Compliance API, called with a Compliance Access Key.